**How do I completely quit Claude for Desktop? I switch between Windows, a Mac and Linux.**

Each platform has its own method:

- **Windows:** Right-click the Claude icon in the system tray and select "Quit" or "Exit". The icon may be tucked away in the "hidden icons" menu.
- **macOS:** Use Cmd+Q, or select "Quit Claude" from the menu bar.
- **Linux:** Right-click the Claude icon in the system tray and select "Quit", or run this from a terminal:

```bash
pkill -f claude-desktop
```

A full quit matters after you change your MCP server configuration. Merely closing the window does not quit Claude for Desktop, and the new configuration won't take effect that way.